**The return type changes when a Models call moves to the beta namespace**

Switching a call from `client.models` to `client.beta.models`, which the SDKs for Claude API version `2026-10-21` require for sending beta headers, also changes the type that describes a model. Variables or annotations written for the old call used `ModelInfo` (in Ruby, `Anthropic::ModelInfo`). After the switch, they need to match what the beta methods hand back, which is `BetaModelInfo`, or `Anthropic::Beta::BetaModelInfo` in Ruby.